Terraform is a plugin listed in the Claude plugin marketplace on claude.com. Its listing describes the Terraform MCP Server, which it says "provides seamless integration with Terraform ecosystem, enabling advanced automation and interaction capabilities for Infrastructure as Code (IaC) development." By that description, the server is aimed at IaC work, and it offers two kinds of capability there: automation and interaction.